Keeping the API contract in one authoritative place is the job of a `shared/` directory of types and schemas in projects planned for Anthropic's archived re:Invent 2025 coding agent demo. Beside it, `frontend/` contains the client application, `backend/` contains the server-side handlers, and `infrastructure/` contains infrastructure-as-code definitions written with tools such as CDK or Terraform. This four-directory monorepo layout is the architecture note given in `BUILD_PLAN_TEMPLATE.md` of anthropics/riv2025-long-horizon-coding-agent-demo.